A game studio's chat-moderation service is written in Rust and deployed on AWS. The developer wants it to consult Claude using AWS credentials and expects to need an extra crate or home-made request signing.

The Rust SDK supports Claude Platform on AWS, the Anthropic-operated access to Claude that uses SigV4 request signing, AWS IAM and AWS Marketplace billing. Support is switched on through the `aws` feature of the `anthropic` crate:

```bash
cargo add anthropic --features aws
```

The client type lives in the `anthropic::platforms::aws` module and is created from the environment:

```rust
let client = anthropic::platforms::aws::Client::from_env()?;
```

Before the moderation service starts, `AWS_REGION` has to hold the AWS region and `ANTHROPIC_AWS_WORKSPACE_ID` the studio's Claude workspace ID, because neither has a default. The client is then used like the regular Anthropic client, with a bare model ID such as `claude-opus-5-6`.